Anthropic's clinical-trial-protocol skill (healthcare plugin, anthropics/healthcare on GitHub) sets two general rules for Claude's conduct in the research step. The first is to be thorough, because protocol quality depends on good research. The second is to always report status, so that the user sees database queries and document reviews in real time. The skill supplies formats for those two kinds of message:

```
🔍 Searching [DATABASE] for [terms]...
📄 Reviewing [TYPE]: [name/number]...
```